`root-cause-capa` handles step 2 of the `supplier-escape-to-alternate-source` chain in Anthropic's Claude for Manufacturing plugin, where root cause is established against the supplier rather than the process. The signal pointing toward a supplier cause is lot clustering. The chain frames it as a question: do the failures group by material lot rather than by shift, operator or machine?